A sales analyst named Jorge wants to send a colleague a Claude chat about quarterly targets, but he can't share it. The chat never called an outside app, though it sits in a project that holds content synced from a connected service.

On Claude Team and Enterprise plans, this happens when the organization turns off the setting "Share chats that use connectors." Connectors are Claude's links to outside apps and services. With the setting off, users can't share chats that use connectors or synced content, and that includes every chat in a project that has synced content. Jorge's chat is covered because of its project, whatever the chat itself did. The setting belongs to the organization, so he would need to raise it with the people who manage it.